**Q: We're rebranding. I was going to edit `name` in our Claude plugin's `plugin.json` and ship the update. Any reason not to?**

Yes: leave `name` alone. It's the plugin's permanent identity, the value that people use to install the plugin and refer to it, so it should never change after release. To show a different label, change `displayName`:

```json
{
  "name": "expense-reports",
  "displayName": "Example Corp Expenses"
}
```

Only the two relevant fields of `.claude-plugin/plugin.json` are shown; `name` stays as released while the label is new.

For a plugin that hasn't shipped yet, choose `name` carefully. Use lowercase words joined by hyphens, and make it specific to your product, as in `expense-reports`.